Switching a GitHub repository from read-only access to write access in a Claude Tag Bundle, or the reverse, requires a request that includes both lists. Each list that is sent replaces the existing one, a null value or empty list wipes it, and an omitted list stays as it was. Any entry new to a list has to be available to the organization. Anthropic's beta organization API handles this through Update Bundle Repositories, at `POST /v1/organizations/claude_tag/bundles/{bundle_id}/repositories`.